**Questions about the `auto` permission policy and subagents in Claude Managed Agents**

In a multiagent session of Claude Managed Agents (beta), the agent on the primary thread delegates to subagents, each working in its own session thread. The primary thread is the session-level event stream that your client reads.

*Will my client be asked about every subagent tool call under `auto`?*
No. With `auto`, a call needs your permission only when the server reaches no determination. The `always_ask` policy is the other case in which a call needs your permission.

*Can my messages change the outcome?*
They can. Under `auto`, the `user.message` events that you send can lead the server to allow a call that it would have denied without them.

*Do the delegating agent's instructions to a subagent have the same effect?*
They don't. No content in a subagent's thread is treated as your intent. Your client never posts messages to that thread, and whatever the primary thread's agent sends the subagent isn't counted.

*Why did I see nothing when a subagent's call was denied?*
A denial under `auto` isn't cross-posted. Both the event and the error tool result exist only on the subagent's own stream, at `/v1/sessions/{session_id}/threads/{thread_id}/stream`.

*Does a denial stop the subagent?*
The subagent goes on running after the server denies the call.

*What does get cross-posted?*
Requests that need your client do, namely permission to run a tool call and the result of a custom tool. These reach the primary thread with a `session_thread_id` that names the thread of origin.